**Where does my key go so a Claude Agent SDK agent can authenticate?**

*First time doing this. I've installed the SDK, but I don't know where to get a key or how to hand it over.*

Get an API key from the Claude Console, then set it as the environment variable `ANTHROPIC_API_KEY` in the shell where you'll run your agent. This holds for both the Python and TypeScript Claude Agent SDKs.

On macOS or Linux:

```bash
export ANTHROPIC_API_KEY=your-api-key
```

On Windows, in PowerShell:

```powershell
$env:ANTHROPIC_API_KEY = "your-api-key"
```

Replace `your-api-key` with the real key. The shell matters because the SDK reads the key from the environment of the process that runs the agent.